A greenhouse operator's climate-control software runs only as a desktop application. A developer has written `MyDesktop`, a subclass of `BetaAbstractComputerToolset20260801` (the beta computer use class in the Claude Python SDK) that can type and press keys. She now wants a person to approve each step while the SDK runs the loop.

She opens the driver as a context manager and passes the instance in `tools` to the tool runner. The `confirm` callable is required because the class implements `type` and `key` and leaves them on. `display` is her desktop wrapper, and `ask_user()` is her function that asks a person.

```python
from anthropic import Anthropic

client = Anthropic()
with MyDesktop(
    display,
    confirm=lambda context: ask_user(f'Allow the "{context.member}" tool?'),
) as desktop:
    runner = client.beta.messages.tool_runner(
        model="claude-opus-5-6",
        max_tokens=1024,
        tools=[desktop],
        messages=[
            {"role": "user", "content": "Set zone 3 to 22 degrees."}
        ],
    )
    for message in runner:
        print(message)
```

Returning `True` from `confirm` runs the call, and returning `False` refuses it.